Second waits are latency measures that users of a Claude API application care about besides the one being optimized. Time to first visible output is one example while the whole task is being shortened. A candidate change can improve the main measure and push this other one the wrong way. Unless the owner has stated a worst acceptable value for it, the assumption is that it may be no worse than it is today.